When every piece of text extracted from a PDF form shows up as a "(cid:X)" pattern, structure extraction has produced no usable labels to calculate field positions from. That is one example of the outcome with a scanned or image-based PDF. For such documents, FORMS.md in the pdf skill of Anthropic's anthropics/skills repository directs Claude to a fallback that estimates field locations from page images, named Approach B: Visual Estimation.